# Design note: planning domain entries for a Claude Tag rollout

This note covers a team that manages Bundles through the Claude Tag API, which is in beta and limited to Claude Enterprise organizations. Domain entries are a Bundle's allow and block rules, enforced by Agent Proxy.

**Where entries apply.** Some channels use an environment that we host ourselves. There, entries count only if sessions send requests through an Agent Proxy, so we confirm that routing before relying on any rule. In Anthropic-hosted environments we write no entries for GitHub API requests or Git operations on GitHub, because the repositories that Claude can use control those. Web search also gets no entry. It runs on Anthropic's servers, and no network setting controls it.

**Hosts with credentials.** If a Bundle credential already matches a request, we add no allow entry for it. The request would usually keep its credential, but in some channels, including those with channel-only access, it could be sent without one.

**Hosts used by certificate-sensitive tools.** Allowing a host makes Agent Proxy decrypt its traffic. Client certificates and certificate pinning stop working, so we list affected tools first. We also check hosts like `ghcr.io`: for some GitHub and Anthropic hosts, the proxy drops an `Authorization` header that Claude adds on its own.

**Reviewing blocks.** A block in a workspace Bundle can be bypassed by an allow in a Bundle attached to a channel. Each review of a blocked host such as `api.example.com` therefore covers every Bundle's credentials and allow entries, wildcards `*` and `*.example.com` included, plus each channel's environment. A script can't finish the job, because the API can't read a channel's own Bundle. Someone inspects those in claude.ai.